Request-response logging, a service of Google Cloud's Agent Platform, records prompts and completions for Claude Models on Google Cloud (Google managed). Switching it on gives neither Google nor Anthropic any access to your content. Anthropic's recommendation is to retain at least the most recent 30 days of logs, which help you understand your activity and investigate possible misuse.